Every review at Tomasz's legal department begins the same way. A paralegal searches the document system, downloads the agreement, saves it to the desktop, and uploads it into a chat with Claude. When someone asks whether the company already has an NDA with the counterparty, the routine repeats in a second system.

A Claude connector removes those steps. A connector gives Claude access to a tool that the team already uses, so Claude can locate and read the agreements it needs without anyone moving files by hand.

The recommended order has two steps. Tomasz connects the team's document system first, for example Microsoft 365 or iManage. After that, he connects the place where signed agreements are kept, such as Ironclad.